A member of a Claude Enterprise organization who uploads a new skill, or an update to a plugin, can't use it right away. It becomes usable after its scan finishes with a pass or a warning. In the meantime, if the skill or plugin states that the earlier version is still available, members go on using that earlier one. The wait comes from skill and plugin security scanning, which checks each new version for signs of misuse.